**Why a teammate's instruction applies when you ask**

Priya coordinates events for a trade association. In her team's Slack channel she asks Claude for a venue summary, and it arrives as a table, although she never asked for one. A colleague had told Claude weeks earlier to remember that reports in that channel go out as tables.

Claude Tag memory belongs to the channel, not to a person. Each channel, public or private, has its own notes, and channel memory isn't organized by person, so an instruction one member saved there is part of what Claude reads when another member asks. Priya can see the notes by asking `@Claude what do you remember about this channel?`, and anyone in the channel can change them. In a one-to-one direct message, Claude Tag keeps separate notes for that conversation.